**Q: I put `fastMode` in my Claude Code settings, but Fable 5.2 isn't any faster. Did I write it wrong?**

Your setting may be correct. This entry in your user settings file turns on fast mode, the higher-speed and higher-cost configuration, for a model that supports it:

```json
{
  "fastMode": true
}
```

Fable 5.2 is the exception. There, the setting by itself does nothing until you run `/fast` while Fable 5.2 is the model in use. Switch to Fable 5.2, run `/fast`, and turn it on from there. On Google Cloud, the `fastMode` setting and `/fast` work differently from what is described here.